**Junior dev here, handed a ticket that says "Claude Fable 5.1 agent doesn't report progress." Where do I even begin?**

Work through three steps and keep them in sequence.

1. Confirm delivery. The model's short notes between tool calls come back as progress-update `thinking` blocks, which are empty under the default `thinking.display` of `"omitted"`. Your client may never have been receiving them.
2. Audit the prompt for instructions that suppress narration, such as "hold all findings for the final response," and delete them before adding anything.
3. If updates are still too sparse, add a short system prompt line that says when you want user-facing text from Claude Fable 5.1 and what each update should contain.

The new instruction is the last step, needed only when the first two leave you short.